Voice Cleaner is a plugin listed in the Claude marketplace. According to its listing, it removes background noise from the speech in an audio or video file. The file it works on comes from the user's MegaScenes library, and once the noise has been taken out, the plugin saves the cleaned copy back to that same library. Both kinds of media are accepted as input: a sound-only recording or a video that contains speech.